**Microsoft Entra error `AADSTS9010010`**

`AADSTS9010010` can appear in the browser or in `main.log` while a user signs in to a managed MCP server from Claude Desktop. As the OAuth `resource` parameter, Claude Desktop sends the URL that the MCP server publishes about itself. Microsoft Entra ID rejects a `resource` that isn't an Application ID URI of the API whose scopes are requested, and that rejection produces this error. Either register the URL as an Application ID URI in Microsoft Entra ID, or set **Omit resource parameter** to **On**.